The self-preference bias appears when an LLM judge, a model that scores other models' outputs, comes from the same family as a model under test. Such a judge tends to favour outputs resembling its own. For evals on Claude Platform, the exact model under test should not act as its own judge. When a comparison is close, a judge from a different family or a small jury is worth considering.